A music-teaching app has long offered Claude a custom tool called `key`, which reports a song's musical key. After web browsing was added for sheet-music sites, searches stopped submitting: a request to press Enter ends up in the music analyzer.

The clash comes from routing on `name` alone. Claude's browser use tool (`browser_toolset_20260801`) has a member tool, one of its individual browser operations, that is also named `key`, and a custom tool in the same request may share a member's name. Browser calls from `claude-opus-5-6` carry `"toolset_name": "browser"`, so the pair (`toolset_name`, `name`) is the reliable dispatch key. In Python, where both functions belong to the app:

```python
for block in response.content:
    if block.type != "tool_use":
        continue
    if block.toolset_name == "browser":
        run_in_browser(block.name, block.input)
    else:
        run_custom_tool(block.name, block.input)
```

Results for the browser blocks echo `toolset_name`.